# Four prices for an input token

On Claude Sonnet 5.6, an input token does not have a single price. The base rate is $2 per million tokens (MTok). Prompt caching adds three more rates: a 5-minute cache write is billed at $2.50 / MTok, a 1-hour cache write at $4 / MTok, and a cache read at $0.10 / MTok. Output tokens have a base rate of $10 / MTok. Separately, requests sent through the Batch API are discounted by 50% on input and output alike.

The $0.10 read rate is 5% of Claude Sonnet 5.6's base input price, and that percentage is not universal. Cache reads fall into three tiers:

- **2.5% of base input:** Claude Fable 5.2, Claude Mythos 5.2, Claude Fable 5.1, and Claude Mythos 5.1.
- **5% of base input:** Claude Opus 5.6, Claude Opus 5.5, Claude Sonnet 5.6, and Claude Sonnet 5.5.
- **10% of base input:** other models.

To find a read price, pair the tier with the model's base price. Input / output rates per million tokens are $8 / $40 for Claude Fable 5.2, $4 / $20 for Claude Opus 5.6, $2 / $10 for Claude Sonnet 5.6, and from $0.10 / $0.50 for Claude Haiku 5.5.

The arithmetic has a notable result. Claude Fable 5.2 charges twice what Claude Opus 5.6 charges for base input, yet 2.5% of $8 and 5% of $4 both equal $0.20 / MTok, so their cache reads cost the same. Window size does not explain any of the price gaps, because all four models have a 1M-token context window and a 128K max output.